An on-call runbook for a veterinary clinic's appointment assistant has a blank line headed "operator of the AI service." The developer filling it in knows only that Claude is reached through the clinic's Google Cloud project.

That detail does not settle the question, because a Google Cloud project offers two ways to use Claude, and the label in parentheses names the operator of each. With Claude Models on Google Cloud (Anthropic managed), Anthropic operates the Claude API. With Claude Models on Google Cloud (Google managed), Google operates Claude models as part of Google Cloud's Agent Platform.

The request host shows which applies. Traffic to `claude.googleapis.com` is Anthropic managed, so the runbook says Anthropic. Traffic to an Agent Platform host such as `aiplatform.googleapis.com` is Google managed, so the runbook says Google.